Priya, a paralegal, is tired of copying contract text into a chat window by hand. Setup has told her that her document storage isn't hooked up, and she wants the steps to fix that.

The privacy-legal plugin in Anthropic's claude-for-legal repository covers this in its cold-start-interview skill, which tells Claude to explain how to connect any connector that shows as not connected. The skill's example uses Box. In Claude Cowork, the path is Settings → Connectors → Add → Box → sign in. In Claude Code, the user adds the Box MCP (Model Context Protocol connector) to the config, or does it via `/mcp`.

The plugin still works without the connector, and Priya would keep pasting documents in. Once it is connected, document pulls are automatic.